**There's a project called "Ask your org" in my Claude Desktop on 3P app. Where does Claude get its answers there? I'm curious whether it sees the same things for me as for my teammates.**

In the **Ask your org** project, Claude answers questions about your organization from the connectors that you, the user, have on. It works like the project of the same name in claude.ai.

Because the answers draw on the connectors that each user has on, a teammate with a different set of connectors enabled gives Claude different material to work from. If an answer in Claude Desktop on 3P seems to miss something about your organization, check which connectors you have turned on.